**Claude-issued assertions and unverified addresses**

A Claude-issued assertion is one of the two kinds of identity assertion (signed JWT) in Enterprise Managed Auth, the auto-connect feature for connectors on Claude Team and Enterprise plans. The other kind is issued by the customer's identity provider. The connector's authorization server must refuse a Claude-issued assertion when two conditions hold together: the developer's service hasn't verified the user's address, and that address is on a domain the workspace hasn't verified. The workspace is the customer's tenant in the developer's product.